To remember what her automation consists of, a developer at a concert-venue scheduling tool keeps a wiki page listing agent setups, sandboxes, stored logins, and callback URLs. It is always out of date. Her automation uses Claude Managed Agents on Claude Platform on AWS.

The Claude Console at `platform.claude.com` has a page for viewing and managing each kind of resource:

- **Agents** holds agent definitions.
- **Environments** holds cloud sandbox configurations for sessions.
- **Credential vaults** holds the vaults used for session authentication.
- **Memory stores** holds persistent agent memory.
- **Webhooks** holds webhook endpoints.

She signs in from the Claude Platform on AWS page of the AWS Console and checks these pages instead of the wiki. They go through the AWS gateway (except an agent's **Observability** tab), so her IAM policies determine what she can view and manage there.